An unfinished task and no room left to continue is a failure that a long-running Claude API agent can meet. Imagine one agent given a long list of tools and another that calls a few tools over a great many turns. The first spends space on tool definitions, the schemas describing each tool. The second spends it on accumulated `tool_result` blocks, which hold the outputs of earlier calls. In both cases the resource being used up is the context window, and it can be exhausted before the work is done.